A driving-theory practice app gets single-letter answers from Claude Opus 4.5 by sending `max_tokens` of `1` and ending `messages` like this:

```python
{"role": "assistant", "content": "The answer is ("}
```

The team wants Claude Opus 5.6, which refuses this prefill with a 400 error. The Messages API request changes in four ways:

1. Set the model to `claude-opus-5-6` and delete the `assistant` message.
2. In the system prompt (the `system` field), ask for only the answer's letter.
3. Raise `max_tokens` to cover the whole response. Thinking is always on for Claude Opus 5.6, and its tokens count toward the limit.
4. Take the letter from the `text` block, which may come after a `thinking` block, and stop joining it to `The answer is (`.

The instruction doesn't guarantee how the response begins, so the Python code should verify the letter.